The tax-season-organizer skill in Anthropic's Small Business plugin defines adjusted net income for the tax calculation as follows, where SE tax means self-employment tax and QBI means qualified business income:

```
Adjusted net = net profit − (SE tax ÷ 2) − QBI deduction (if applicable)
```

The QBI deduction can be up to 20% of qualified business income and is significant for many small businesses. The skill leaves it out of the base estimate and has Claude note that the accountant should apply it.